An agent loop needs ways out other than success. When the model answers without calling a tool, the Claude Cookbook's baseline Python loop for the Claude API gives it exactly one reminder, tracked by a `nudged` flag, and quits with no recorded answer if another tool-free reply follows.

```python
if recorder or (nudged and not uses):
    break
if not uses:
    nudged = True
    reminder = {"type": "text", "text": desk_agent.NUDGE_MESSAGE}
    history.append({"role": "user", "content": [reminder]})
    continue
```

`uses` lists the reply's tool calls, `recorder` is the call that records an answer, and `desk_agent` is the cookbook's example module. Replies that hit the token limit or refuse are graded wrong immediately; the loop detects them when `stop_reason` is `"max_tokens"` or `"refusal"`.